A freelance web developer had let Claude run without approval prompts in a project folder. She works on it from her laptop, over SSH and in WSL. After an update, sessions in that folder open in their default mode instead.

Claude Desktop v3.6556.1 (2026-10-22) changed how Code stores a folder's permission mode. The mode became saved separately for the local computer, for each SSH host and for each WSL distribution, so a choice in one place is not shared with the others.

The update also reset some earlier choices. Folders set to Bypass permissions start in their default mode until the user picks it again and confirms. On SSH and WSL, earlier picks that were more permissive than the default no longer apply. To get her setup back, she picks and confirms the mode in each environment where she wants it.